# Handoff note: EFS verification in progress at end of shift

**Platform:** Claude Models on Google Cloud (Anthropic managed). **Feature:** Enterprise Frontier Safeguards (EFS), which is in beta and applies to every request in a workspace where it's turned on.

Marek, I saved the new EFS workspace with our Cloud Storage bucket this afternoon, and the check is half done.

**Finished**

I sent a few test requests with no sensitive content, each using the new workspace's ID. That ID isn't only for testing. Every later request that we want EFS to cover has to use it too.

**Waiting on**

Nothing new has appeared yet under `safeguards-data/slab/` in our organization's folder of the bucket, which is the path to watch. No other workspace sends data to this bucket, so a new object there will tell us that the change took effect. If you learn that some other workspace does write to it, the object proves nothing about our change, and you should ask our Anthropic account team before any real traffic goes out.

**What you do next**

1. Write down when the first new object arrives. The 10-minute wait starts at that arrival. My save time and my first test request don't start the clock.
2. During those 10 minutes, send the workspace test requests only, and leave our traffic on the existing workspaces.
3. In the Claude Console, open the Workspaces page, select the new workspace, and look under **Data retention** at **Cases, transcripts**. It should show our bucket. If the setting is missing or shows something else, keep real traffic back and contact the account team.